# Porting the Linked billing callback handler from Python

No SDK covers `auth.claude.com`, so a team building Linked billing (Claude Platform OAuth, beta) in any language makes the code exchange over HTTP. The exchange trades the code from a customer's approval for a connection ID and OAuth tokens. This Python handler is the behavior to reproduce:

```python
import os
import secrets
from pathlib import Path

import httpx2  # comes with the Anthropic SDK


def handle_callback(params: dict[str, str], state: str, code_verifier: str) -> dict:
    if not secrets.compare_digest(params.get("state", "").encode(), state.encode()):
        raise ValueError("state does not match")
    if params.get("iss") != "https://identity.anthropic.com/users":
        raise ValueError("iss does not match")
    if "error" in params:
        raise PermissionError(params["error"])

    assertion_file = Path(os.environ["CLIENT_ASSERTION_FILE"])

    response = httpx2.post(
        "https://auth.claude.com/v1/oauth/token",
        json={
            "grant_type": "authorization_code",
            "code": params["code"],
            "code_verifier": code_verifier,
            "redirect_uri": "https://app.example.com/claude/billing/callback",
            "client_id": "clid_01ABcDeFgHiJkLmNoPqRsTuV",
            "client_assertion_type": "urn:ietf:params:oauth:client-assertion-type:jwt-bearer",
            "client_assertion": assertion_file.read_text().strip(),
        },
        timeout=10,
    )
    if not response.is_success:
        raise RuntimeError(f"Exchange failed: {response.status_code} {response.text}")
    return response.json()  # connection_id and the tokens
```

Preserve these properties in the port:

1. **Order.** Verify `state` (the same browser returned) and `iss` (Claude sent the callback) first. A missing value fails just as a wrong one does. Then check for `error`, which means that nothing was linked.
2. **Distinct failures.** The handler separates a mismatch (`ValueError`), an error callback (`PermissionError`) and an unsuccessful exchange (`RuntimeError`).
3. **Body.** Send all seven fields as JSON. The `redirect_uri` has to be the one from your pushed authorization request, the back-end call that started the approval. The `code_verifier` is the PKCE secret that you stored then.
4. **Timing.** Exchange immediately, since a code lasts 5 minutes.

Porting bugs in `redirect_uri` or `code_verifier` have a cost. Either mistake returns `invalid_grant` and consumes the code, so the customer must approve again. An expired or previously used code returns `invalid_grant` too. A timeout calls for different handling: send that same code one more time.